At a client handover, a freelance consultant is told to use "the support team's vault". He has only that friendly description, and he needs the exact identifier that sets this vault apart from the others.

The Anthropic Terraform provider, in public beta, returns both kinds of label through its `anthropic_beta_vaults` data source. For each vault in `items`, `id` is the unique ID, of the form `vlt_...`, and `display_name` is the human-readable name. A third attribute, `metadata`, is a Map of String that holds arbitrary key-value metadata attached to the vault. Printing the three together lets him find the right one:

```hcl
data "anthropic_beta_vaults" "all" {}

output "vault_labels" {
  value = { for v in data.anthropic_beta_vaults.all.items : v.id => {
    display_name = v.display_name
    metadata     = v.metadata
  } }
}
```

The output is keyed on `id` because that is the attribute documented as unique.